Wash-sale coordination and a household's overall allocation picture can involve assets that the reviewed system does not hold, for example a spouse's 401k or money at a different custodian. No connector exists for these outside accounts. Claude is therefore instructed to ask the advisor whether relevant ones exist and, where they do, to request their holdings by hand. Anthropic's Claude for Financial Advisors plugin covers this step under the name held-away accounts in its portfolio-rebalance-review skill.